Old object versions and half-finished uploads piled up in other buckets at a sheet-music search service, so its developer drafts cleanup rules for the new bucket that holds Claude data.

The Enterprise Frontier Safeguards (EFS) CloudFormation template already gives its Amazon S3 bucket lifecycle rules for this:

- Noncurrent versions under `slab/`, `media/`, `safeguards-data/slab/` and `safeguards-data/media/` expire after 3 days.
- Inventory reports under `inventory/` and `safeguards-data/inventory/` expire after 14 days.
- Incomplete multipart uploads are aborted after 7 days.
- Expired delete markers are removed.

```yaml
- Id: anthropic-abort-incomplete-multipart
  Status: Enabled
  AbortIncompleteMultipartUpload:
    DaysAfterInitiation: 7
```

His draft should be dropped, and the existing rules kept as written. A bucket that lacks one of the required rules, or that has an added expiry rule, fails "Test setup" or a later check.